`loss_usd` is a required object on the claude-for-manufacturing pulse day record with the shape `{scrap, downtime, currency}`. Its `downtime` is null when unpriced, and its `scrap` is null when no standard cost was available. `unpriced` lists each quantity left unpriced and why. `rate_source` is an enum taking `env_variable`, `profile_confirmed`, `profile_placeholder` or `unset`, and it never holds the rate value itself.

```yaml
loss_usd: { scrap: 412.50, downtime: 1187.50, currency: USD }
rate_source: profile_placeholder
unpriced: ["PN-4402-A scrap, unit conflict each / box12"]
```